`aws:SourceAccount` does not belong in the KMS key policy for a customer-managed encryption key (CMEK) on Claude Platform on AWS. When Anthropic calls your key, the source ARN is the only source value those calls send. The condition to keep is `aws:SourceArn`, on both service principal statements. IP-based restrictions should be left out of this key policy too.